After an AI model answers a prompt, someone has to assess the answer for quality, relevance and bias, and then use that assessment to write a sharper follow-up prompt. The judgment is carried forward into the next request. In Claude Academy's "AI Fluency for K-12 Educators" course, this skill is called Discernment, and it forms the judging half of the Description-Discernment loop, whose other half is describing what is wanted.